Debugging a language tutoring app, a Go developer wants to compare a response's parsed ID with the JSON text that the Claude API returned for it. She has been printing the entire response and searching through it by eye for that one property.

With the Anthropic Go SDK, a property that the response struct defines has an entry under the struct's `JSON` member. Calling `Raw()` on that entry returns the property's raw JSON as a string. For the ID, the call looks like this:

```go
fmt.Println(message.JSON.ID.Raw())
```

The variable `message` is a response struct, such as the result of `client.Messages.New()`. This form applies because the struct defines the ID. Had she wanted a property missing from the struct, the lookup would go through a map instead, as in `message.JSON.ExtraFields["my_field"].Raw()`.